Priya is about to give Claude a Jira token and wants it limited to a few API paths. What bothers her is the gap between saving the token and tightening it, when Claude could already be using it with full reach in Slack channels.

Her concern matches how Claude Tag behaves: a service's first credential added on the **Claude's connectors** tab is on in every workspace and channel as soon as it's saved. The way around this is a bundle, a named set of connectors and other access that applies nowhere until it's given places. With the **Owner** role or the **Claude Tag Admin** permission, Priya creates a new bundle, adds the connector to it, and selects **Edit** from the menu on its row under **What's in it** to restrict path or method. She adds the bundle's places last.